SourceKit-LSP is Apple's language server for Swift and the one that the Swift LSP plugin for Claude Code relies on. It ships bundled with the Swift toolchain. As a result, a developer who already has Swift installed on their system does not need to install the language server as a separate step.